**Q: Hi! I've got a list of team members, and for each one my Claude agent has to make the same couple of lookups and then crunch a few numbers. It feels wasteful to do it all through the model. Is there a better pattern?**

There is: Programmatic Tool Calling (PTC) in the Claude API. Claude writes code that calls your tools from the code execution environment, so repeated lookups become a loop. PTC is a good choice when multiple tool calls are needed in sequence or in loops across similar entities, such as checking expenses and budgets for each team member. It also suits cases where computational logic can reduce what needs to flow through the model's context, like your number crunching. One condition applies: the lookups should be safe to run repeatedly without human oversight.